**Is `"drop_block"` always the right quick fix?**

*I've been treating `"drop_block"` as the universal answer to the Claude API's 400 about a thinking block "bound to a different conversation" on Claude Sonnet 5.5. Are there cases where I shouldn't use it?*

Yes, there are two. Setting `thinking.block_binding.prefix_mismatch_behavior` to `"drop_block"` (with the beta header `anthropic-beta: thinking-binding-controls-2026-08-01`) is the usual way to have the API discard thinking blocks that fail the preserved-thinking prefix check. Skip it and take the thinking out of the history by hand when either of these applies:

- You deleted a secret, personal data, or injected text from the conversation history.
- Your requests turn thinking off.

Manual removal has to go further than the error text suggests, because deleting only the block it names isn't enough.